**TypeScript SDK: is a 401 after rotation a sign the customer's link broke?**

*We refreshed a linked customer's tokens, and shortly afterwards one Claude API call from the sandbox failed with 401. My teammate wants to relink.*

Send the request again first, because one `401` at that point is expected. Under Linked billing (Claude Platform OAuth beta), each customer has their own access token, and within a few minutes of a refresh, requests that carry the earlier token get a `401`.

The TypeScript SDK, used on its own, lets that one request fail, and the C# SDK behaves the same way. Your code sends the failed request once more, and the next request uses the new token. Make sure the refreshed token has been written to the sandbox's credentials file.